**Exit code 2 in Claude Code hooks**

Exit code 2 is the blocking error for a Claude Code hook on almost every event. When a hook exits 2, its standard error is fed back to Claude as context. Any other non-zero code is non-blocking: standard error gets logged and Claude carries on. Exit code 1 falls into that group even though it feels like an error, so Claude runs the command anyway. A hook meant to stop something must exit 2, not 1.